**Holding a short cache open across occasional breaks**

Picture a Claude Sonnet 5.5 session in which one turn in twenty, or one in ten, comes after a wait of 6 to 32 minutes. The 1-hour prompt cache covers such waits, but Anthropic measured an approach that averaged 16% less in the first case and 8% less in the second. Pricing the same sessions' tokens at 1-hour rates gave similar margins: 15% to 16%, and about 10%. The approach stays on the 5-minute cache and refreshes it during each wait with keep-alive requests.